**Q: Create Workspace gave me back a `compartment_id`. What is that, and do I need to do anything with it?**

In the Claude API's Workspace object, `compartment_id` identifies the Workspace's encryption compartment. Whether you use it depends on the cloud that holds your customer-managed encryption key (CMEK).

With an AWS KMS key that isn't bound to a user profile, reference the value in your KMS key-policy condition so the key is scoped to this compartment. On GCP and Azure, Anthropic enforces the compartment binding automatically, so you do not need to reference the value in your key configuration. The CMEK integration guide describes the full required key configuration.